The Claude Tag Stripe connector works by calling Stripe's HTTP API, and its **Allowed websites** field is preset to `api.stripe.com`. Two things it should not be confused with are an MCP (Model Context Protocol) server and a member's personal claude.ai connector. It is neither of those. An admin adds it in the Claude Tag settings, and Claude uses its own credential with it.